**Scriptivox: transcription through Claude**

Scriptivox is a plugin in the Claude marketplace that converts spoken recordings into written text. It handles meetings, interviews, podcasts and videos, and the text it produces can afterwards be turned into minutes, show notes or subtitles. Its marketplace listing says that it transcribes recorded audio and video accurately in 119 languages and marks the output with speaker labels, which show who is talking, and timestamps, which show when each passage was spoken.

A recording can reach Scriptivox by three routes. The first is a link: the user asks Claude to transcribe a file shared from Google Drive or Dropbox. The second is a direct upload, in which the user drops a file into the upload box that appears in the chat. The third skips the file altogether, because the user sends a bot to record a call held on Zoom, Google Meet, Teams or Webex.

The work is divided between the plugin and Claude. Scriptivox produces the transcript, and Claude can then read that transcript and write something from it. The listing names three such products:

- minutes that include owners and due dates
- show notes with chapters
- captions

A recorded team call, for instance, can become a set of minutes, while a podcast episode can become chaptered show notes and a video can receive captions.